**When Claude Code skips the Claude for Government gateway sign-in**

If the Claude Code command-line tool starts working on an agency device without requiring the user to sign in to the Claude for Government gateway, a leftover cloud provider setting can be the cause. When a user has never signed in, or their sign-in has expired, Claude Code falls back on a provider previously chosen in the user's environment or Claude Code settings, with Amazon Bedrock as one example. The fix when deploying this early access setup is to clear that earlier provider selection from every device being connected to Claude for Government.